The 100,000-character limit in Claude Managed Agents (beta) marks the point where a tool's output stops being passed to the model whole. It corresponds to about 25,000 tokens. Output that exceeds it is written automatically to a file in the sandbox. In its place the model is given a truncated preview and the file's path, from which it can read the full content.